`/maker-setup`, the slash command in the cwc-makers plugin (anthropics/claude-plugins-official) that onboards a Code-with-Claude Makers Cardputer, can be run again later. By the command's own account, doing so just re-downloads the moremas/build-with-claude repo, which it puts at about 500KB. The command concludes from this that no update mechanism is needed. The remark closes its first step, the one that fetches the repo.